Speaking a prompt to Claude Code instead of typing it works differently depending on where you are. A Mac user can tap fn twice to use macOS system dictation in any terminal. On iOS, dictation is switched on in system settings. Desktop has a microphone icon, the voice button. In the CLI, you hold the space bar after running `/voice`. Voice in Claude Code starts out turned off, and an organization's policy can disable it.